A finance team lead handed her accountants a custom package of Claude instructions last week. One of them has just tried it and comes back with requests for changes, and she asks herself whether the work was supposed to be finished at delivery.

The skill-creator skill in Anthropic's anthropics/financial-services GitHub repository plans for such requests. Its process for building a skill, a package consisting of a SKILL.md file and optional bundled resources, continues past packaging. Step 6, the last step, is iteration. After testing a skill, users may request improvements, and this often happens right after they use it, when they have fresh context of how the skill performed.

The accountant's timing fits that description. The team lead takes what he noticed, works out how SKILL.md or the bundled resources should be updated, makes the changes and tests the skill again.